A miss followed by a pass on the same Claude model tier leaves a question open in an eval-driven cost search: might the next tier down, given more effort, meet the quality floor for less? The search may test that, provided the lower tier's configurations are projected to cost less than the passing one, whose cost is c*. It pits a smaller model's hard work against a smarter model's light effort, and it is the sole fork in the model × effort walk, known as an overlap probe.